**Tag-based JSON extraction**

Tag-based extraction has Claude place each JSON item inside tags named in the prompt, for instance one dictionary in `<athlete_sports>` tags and every additional dictionary in its own `<athlete_name>` tags. A regex then collects them. It is meant for very long, complicated prompts with multiple JSON outputs, where searching for "{" and "}" fails, and it works on every Claude model. In Python, with the reply text in `message`:

```python
import json
import re

def extract_between_tags(tag: str, string: str, strip: bool = False) -> list[str]:
    ext_list = re.findall(f"<{tag}>(.+?)</{tag}>", string, re.DOTALL)
    if strip:
        ext_list = [e.strip() for e in ext_list]
    return ext_list

athlete_sports_dict = json.loads(extract_between_tags("athlete_sports", message)[0])
```